**Q: We're on a Team plan. Which agreement covers the data that the Claude Science desktop app sends to Anthropic, and is it encrypted?**

For Team and Enterprise organizations, Anthropic processes that data under its Data Processing Addendum, and the data is encrypted both at rest and in transit.

Retention has its own rules. Each time Claude responds, the app sends a request carrying the conversation so far, and Anthropic keeps these requests as model-call logs. The logs follow Anthropic's commercial data retention policy. That policy includes longer retention for content that automated trust and safety systems flag and for content whose retention the law requires.

Access to the standalone desktop app ended on December 16, 2026 (January 8, 2027 for Enterprise), and Claude Science is now in Claude.